`result.type` on the `workflow_run.status_ended` event is the first field a client should check when a dynamic workflow run ends in Claude Managed Agents (beta). A run is one execution of a workflow started by the session's agent. `completed` means the workflow finished, which is no sign that the work passed. `stopped` means either the agent stopped the run or the session was archived, and the event doesn't say which. `error` means the run couldn't finish. More values can be added, so treat an unknown one as a run that ended some other way.

```json
{"type": "completed"}
```

```json
{"type": "stopped"}
```